With the stdio transport, the evaluation harness starts the MCP server itself, so it has to be told what to run. It takes a command (for example `python` or `node`), arguments for that command (for example `server.py`), and any environment variables written as `KEY=VALUE`. In the mcp-builder skill's `evaluation.py`, from Anthropic's anthropics/skills repository, these go in `-c`/`--command`, `-a`/`--args` and `-e`/`--env` respectively.

```bash
python scripts/evaluation.py \
  -t stdio \
  -c python \
  -a my_mcp_server.py \
  -e API_KEY=abc123 \
  -e DEBUG=true \
  evaluation.xml
```